**Our spokespeople skim their media briefs and forget them. Has anyone done something smarter with Claude Cowork?**

Airtree, the venture capital firm, has one example. Its Head of Marketing and Comms took a dense media briefing document and used Claude Cowork to turn it into an interactive quiz app for spokesperson interview preparation. As Airtree Partner Jackie Vullinghs described it to Anthropic, the app pulled key messages, insights and data points out of the briefing. It then used them to prompt the spokesperson to think through their responses, instead of passively reading the brief before an interview.